**Schema-less tools: computer use on Claude Platform**

The computer use tool on Claude Platform, which gives Claude screenshot, mouse and keyboard control of a desktop, is a schema-less tool. With other tools, the developer supplies an input schema describing the arguments. Computer use needs none, because its schema is built into Claude's model and can't be modified. Declaring the `computer_toolset_20260801` client toolset in the `tools` array can therefore take only its type:

```json
{ "type": "computer_toolset_20260801" }
```

That entry gives Claude 17 member tools, including `screenshot`, `left_click`, `type` and `zoom`, and your application runs each call in an environment you control.